An answer about sending images to Claude added file size limits and a maximum image count that the reference answer lacked, and it still passed. Another answer listed two streaming delta types as a numbered list instead of prose, and it passed too. Neither response contradicted its reference or dropped anything critical. These verdicts came from Claude 3.5 Sonnet, acting as judge in the recorded end-to-end evaluation of the July 2, 2024 Claude Cookbook guide on retrieval augmented generation (RAG), where meaning counted and phrasing or added detail did not.